Two features of the Claude for M365 Office add-in each add a domain to the network allowlist when users sign in with Claude accounts and inference goes to the Anthropic API (the 1P configuration). Work across apps communicates over a WebSocket bridge, so using it means allowing `bridge.claudeusercontent.com`. MCP (Model Context Protocol) connectors send their tool calls through a proxy, so using them means allowing `mcp-proxy.anthropic.com`.